The IAM role behind a moving company's inventory assistant already makes SigV4-signed calls to Claude Platform on AWS. Now the developer wants that role to generate temporary tokens for a chat widget's gateway, and wonders whose permissions count once the gateway starts sending them.

For a short-term API key, the permissions belong on the principal whose AWS credentials were used to generate the token. That principal needs what API key authentication requires:

- `aws-external-anthropic:CallWithBearerToken`, which allows API key authentication
- the permissions that SigV4 principals need: `aws-external-anthropic:CreateInference` on the workspace, plus `sts:GetWebIdentityToken` and `sts:TagGetWebIdentityToken`

Since this role already works with SigV4, the action to add is `aws-external-anthropic:CallWithBearerToken`. If a 403 `permission_error` names either STS action, grant both to the IAM principal that the error message identifies.